A gym chain runs three tool servers, for class bookings, billing, and equipment repairs. To keep things simple, the developer wants one agent token that works on all three and can be renewed without asking again.

That design doesn't fit workload authorization grants, the signed JWTs that a self-hosted Claude Managed Agents deployment trades at an OAuth authorization server for access tokens. In exchange for a grant, the authorization server issues a short-lived bearer token and no refresh token.

Each token also gets a narrow audience. The token request names one MCP server in its `resource` parameter, and the token's audience must be one that only this MCP server accepts. A token issued for class bookings then carries an audience that the billing and repair servers don't accept. The MCP servers do their part by checking the audience, along with issuer, expiry, and scope, before acting on a request.